A newly created API key may be limited to the organization that created it, or it may have access across the entire parent organization. The Claude API's compliance activity feed, read through `GET /v1/compliance/activities`, reports which case applies in an optional boolean named `restricted_to_organization`. The same record identifies the new key by its tagged ID in `api_key_id` and may list the key's scopes in the optional `scopes` array. The activity that holds these fields, logged on creation of a key, has the type `api_key_created` and the object name `APIKeyCreated`.